Did Anthropic build the Skill, or did your team upload it? The answer decides one required value in a Claude Messages API request that uses Agent Skills, the folders of instructions, scripts, and resources that extend Claude. An uploaded Skill is declared with the value `custom`, and a pre-built one under Anthropic's maintenance is declared with `anthropic`. The field that records this source is `type`, which sits next to `skill_id` in every entry of the `skills` array inside `container`.